Protocol features in a new Model Context Protocol (MCP) specification version are expected to reach SDKs within the timeline that an SDK's tier requires under the SDK Tiering System. For that to happen, the release plans of Tier-1 SDKs have to line up with specification version dates. Lining them up is called release coordination, and it is one of the in-scope responsibilities of the MCP SDK Working Group.